Prompt caching is already switched on for a mobile banking app's bug-intake agent, which reads tester reports and their screenshots. The team lead doubts that shrinking inputs is worth a sprint, reasoning that the cache has taken whatever savings there were.

Anthropic measured a similar setup on an earlier Claude model. An issue-triage agent worked through 20 real bug reports with screenshots from a public repository, and a longer variant of the same job used 2.6 times the tokens. With caching on, input trimming cut the cost of both runs further. The trimming consisted of image resizing, which right-sizes vision inputs, and tool search, which loads tool definitions only when they are needed.

The team can try those two levers on Claude Platform on top of caching, judge them by net effect, and check with cache diagnostics that the cached prefix holds.